**Q: Is TLS 1.2 going to keep working with the Claude API, or should I put an upgrade on our roadmap?**

Put it on the roadmap. Anthropic said on December 18, 2026 that the Claude API will require TLS 1.3 in the future. That announcement gave no cutoff date.

One group was told to act immediately. The API's TLS certificates were changing to P-384 keys, so any client or proxy running TLS 1.2 without P-384 support needed a fix right away. There were two options: enable TLS 1.3, which Anthropic recommended, or enable P-384 on the existing TLS 1.2 setup. Choosing TLS 1.3 handles the certificate change and the future requirement in one step. Check proxies as well as application clients, since the condition covers both.